# Message Threads in the Anthropic Ruby SDK

A message thread is a beta feature of the Anthropic Ruby SDK that stores a conversation on the server. Because the server holds the history, each request carries only the messages that are new since the last one. You create a thread with `client.beta.messages.thread`, which accepts the same params as `client.beta.messages.create`. Creating it makes no request, and nothing is sent until the first turn.

```ruby
thread = client.beta.messages.thread(
  model: "claude-sonnet-5-6",
  max_tokens: 1024,
  system_: "You are a concise travel guide."
)

reply = thread.send_message({role: :user, content: "Name one thing to see in Lisbon."})
puts reply.content.grep(Anthropic::Models::Beta::BetaTextBlock).first&.text

reply = thread.send_message({role: :user, content: "How do I get there from the airport?"})
```

The second `send_message` transmits the airport question alone, and the conversation continues from the first reply. When the conversation involves tools, `thread.tool_runner` runs the tool loop over the same thread.

A reply is not always complete when it arrives. With `resumption` enabled and the `resumption-2026-10-08` beta, a reply can stop early, and calling `send_message` with no messages resumes it. The procedure differs if a runner from `thread.tool_runner` was the one that stopped: call `thread.tool_runner` again, and repeat on the new runner any `add_tools` and `remove_tools` calls that you made on the old one.

Threads do not copy the objects that you pass to them. If your code edits one of those objects afterwards, the edit can reach later requests, and that includes automatic resumes, where the SDK continues an unfinished turn for you. An application that serves several users should therefore give each user a thread and objects of their own.